The Common Room plugin's `watchlist` skill, published in the anthropics/knowledge-work-plugins repository, lists its trigger phrases in its description. They are "what changed on my accounts", "anything new on my accounts this week", "which of our champions changed jobs", "watch these accounts", "track my champions" and "what should I work on today". The phrases cover both kinds of thing the skill monitors for a seller: accounts and champions.